**Q: How many files can the root `REVIEW.md` pull in with `@` lines, and does Code Review truncate them if they're too big?**

Claude Code's Code Review has two limits here. The root `REVIEW.md` can include up to eight different files, and `REVIEW.md` together with everything it includes must stay under 150,000 bytes.

Nothing gets truncated. If a file would bring the total to the byte limit, Code Review skips that entire file instead of reading part of it, so none of its rules apply. The review's check run reports how many include lines were skipped for either limit. When you see that count, merge small files to get down to eight, or shorten the text. Includes are expanded only when `REVIEW.md` is read from a protected branch.